Twenty minutes before a video meeting, a solutions engineer named Tomás learns that he is joining in place of a colleague. He has never spoken with this company, does not recognize the names on the invite, and has no idea what to raise first.

Call Prep, a feature of the Common Room plugin in the Claude marketplace, is built for the time before any meeting. It pulls together four things: a company snapshot, attendee profiles, recent signals, and talking points. Signals, in the plugin's listing, are data from product usage, engagement, and intent.

Each piece matches one of the gaps Tomás has. The company snapshot covers the business he is meeting, and the attendee profiles cover the unfamiliar names. Recent signals show what has been happening in the account lately, while the talking points give him subjects to bring up.